Local reproduction is the practice of recreating a production problem in a controlled setup on a developer's machine. Anthropic's article "Fix software bugs faster with Claude" (October 28, 2025) notes that it allows breakpoints and step-through debugging. The article also warns that many production issues occur only under combinations of system load, third-party behavior and real user data that staging environments can't replicate. Performance problems and race conditions, it adds, behave completely differently under artificial test conditions.